Authors on Mei's team usually count as one of the approvals on their own pull requests. This time the check's summary tells her she doesn't count, and the tally is one short.

With Claude Approvals, the GitHub check that tracks who still has to approve, that summary is her cue to approve her own pull request by comment. She has write access, so she posts a new comment whose only text is:

```
@claude approve
```

An hour later she spots a bug and wants to take the approval back. To withdraw it, she edits or deletes each of her `@claude approve` comments on the pull request.

After fixing the bug, she can't restore the approval by editing an old comment back to its original wording. Approvals doesn't count an edited comment as an approval, so she posts a new `@claude approve` comment.